**What `retrieved.content` holds**

`retrieved.content` in the Python SDK snippet below is the full text of the newest version of a live memory in a Claude Managed Agents memory store (beta). Here `mem` is an existing memory and `store` is the store that contains it.

```python
retrieved = client.beta.memory_stores.memories.retrieve(
    mem.id,
    memory_store_id=store.id,
)
print(retrieved.content)
```

However many times the memory has been edited, this call reflects only the most recent write. Earlier states are reached through the memory version endpoints, which return whatever history is still retained.